To survive flaky networks, the author of a ski-resort snow-report writer wrapped its Claude API sign-in in a retry loop. The loop fetches one identity token at the top and resends it on each attempt. After one exchange goes through, any repeat with that token is refused with `Authentication failed`.

This is a replayed assertion in Workload Identity Federation (WIF). The assertion is the JWT from the identity provider that is sent to `POST /v1/oauth/token`. If it carries a `jti` claim, it can be exchanged only once, and a second exchange of the same JWT fails. The authentication history page in the Claude Console lists those attempts with the reason `jti_reused`.

Minting a fresh assertion for each exchange fixes it, so the token fetch belongs inside the loop. A refresh that rereads a token which has not rotated fails the same way.